The smb-onboard skill handles first-time setup in Anthropic's Small Business plugin, and the phrase "get me started" triggers it. In the skill's example transcript, Claude opens by welcoming the made-up owner and setting expectations for the session: it "takes about 15 minutes and ends with me knowing enough about your business to be immediately useful." Triggering on that phrase is the first item in the skill's happy-path pass criteria.